**`BetaBillTo` and `BetaBillingPolicy`**

`BetaBillTo` is a type in the beta Messages API of the Claude platform that states who is billed for a request. It accepts one of two string values:

```
BetaBillTo = "self" or "user_profile"
```

A second billing type, `BetaBillingPolicy`, is an object and not a string value. It declares which organization is billed for the request.